An engineer at an accounting startup has a calculator function that Claude calls from a Ruby service. The first lines of the function tidy up the incoming arguments, and the actual arithmetic is buried underneath. He wants the preparation step kept apart from the work.

The Anthropic Ruby SDK has a hook for this. A tool is a subclass of `Anthropic::BaseTool`, and it can override `#parse` to pre-process the tool call arguments before `#call` runs. The `parse` below returns the value unchanged, and he replaces its body with his preparation code, leaving `call` with only the calculation. A tool like this can be passed to the beta tool runner, `client.beta.messages.tool_runner`, which executes tools automatically.

```ruby
class CalculatorInput < Anthropic::BaseModel
  required :lhs, Float
  required :rhs, Float
  required :operator, Anthropic::InputSchema::EnumOf[:+, :-, :*, :/]
end

class Calculator < Anthropic::BaseTool
  doc "i am a calculator and i am good at math"
  input_schema CalculatorInput

  def parse(value) = value

  def call(expr)
    expr.lhs.public_send(expr.operator, expr.rhs)
  end
end
```